**`Write(<path>)` and `Glob(<path>)` never match**

`Write(<path>)` and `Glob(<path>)` are permission rule forms that never match in Claude Code. Each has a working replacement: write `Edit(<path>)` where you had `Write(<path>)`, and `Read(<path>)` where you had `Glob(<path>)`. Claude Code flags either mistake with a configuration warning that names the replacement:

```text
Write(<path>) never matches · use Edit(<path>)
Glob(<path>) never matches · use Read(<path>)
```